**MCP tool search on Google Cloud's Agent Platform**

Tool search, Claude Code's mechanism for deferring MCP tool definitions until they're needed, depends on model generation when you use Google Cloud's Agent Platform. With Claude Opus 4.5, Sonnet 4.5, Haiku 4.5, and later models, it is on by default, matching the Anthropic API. With earlier Agent Platform models, Claude Code loads all MCP tools upfront, since the serving stacks for those models reject the beta header that the feature requires. `ENABLE_TOOL_SEARCH=true` can't force it on for them.